**What gets stored when I use structured outputs on Claude Platform? Is the answer different for strict tools?**

Structured outputs have qualified eligibility for zero data retention (ZDR), and restrictions apply to Covered Models. Your prompts and Claude's outputs are not stored. The one thing cached is the JSON schema, which is kept for up to 24 hours since its last use. Note that the window counts from the most recent use of the schema.

The same terms apply to both structured outputs features. They cover JSON outputs (`output_config.format`), and they also cover strict tool use (`strict: true` on tools), because it uses the same grammar pipeline.